# Comparing the Modes of `/deadlines`, and `--complete` with `--close`

The `/deadlines` skill belongs to the legal-clinic plugin in Anthropic's claude-for-legal repository on GitHub. It keeps the central record of case deadlines for a law school clinic, and students and supervisors use it to log a deadline, check what falls due this week, pull a report or change an entry. Its argument hint lists the available flags:

```
[--add | --report (default) | --update [id] | --complete [id] | --close [id] | --horizon=N]
```

| Flag | What it does |
|---|---|
| `--add` | It logs a new deadline. |
| `--report` | It produces a cross-case rollup and is the default. |
| `--update [id]` | It modifies fields and logs a dated note. |
| `--complete [id]` | It marks a deadline done. |
| `--close [id]` | It closes a deadline without completing it. |
| `--horizon=N` | It expands the report, as in `/deadlines --report --horizon=30`. |

The rollup covers overdue items and those due in the next 3, 7 and 14 days. It also groups deadlines by owner and by practice area, and it flags any that are unassigned.

The two flags that end a deadline differ in what they require. With `--complete [id]`, the skill directs Claude to confirm with the student that the work was actually filed or submitted before the item counts as done. With `--close [id]`, the work is not treated as completed, so a rationale must go into the notes. Closing suits deadlines that no longer apply, such as when a case settled or a motion was withdrawn.

One rule covers every mode that changes the record: Claude is told to confirm any write before committing it.